**Same schema, different reading code in PHP, Ruby and Rust**

A team with services in three languages can send Claude the same raw JSON schema from each one, using structured outputs to get replies that conform to it. The code that reads those replies differs by SDK. PHP and Ruby take two steps: find the text block among the content blocks, then decode its JSON. Rust takes one step, made directly on the response.

```ruby
JSON.parse(response.content.find { it.type == :text }.text)
```

```php
json_decode($textBlock->text, associative: true); // $textBlock: the located TextBlock
```

```rust
let result: Value = response.parse_output()?;
```

The decoders are `json_decode()` for the Claude PHP SDK, `JSON.parse` for Ruby and `response.parse_output()` for Rust.